A bottling plant's shift handover tool appends "Report time: 06:02:14" to the last block of its instructions, and that block is the one marked for reuse. Savings never appear.

In Claude prompt caching, the block carrying `cache_control` (the breakpoint) produces one entry, a hash of the whole prefix ending there. The timestamp is inside that hash, so the hash differs each time. The lookback then checks earlier blocks, but none ever had a breakpoint, so no entry exists. Every request pays for a fresh cache write, 1.25 times the base input price with the 5-minute TTL, and never gets a read.

The fix is to separate the clock from the fixed text and mark the fixed text, as in this Messages API call with the Python SDK:

```python
client = anthropic.Anthropic()

response = client.messages.create(
    model="claude-opus-5-6",
    max_tokens=1024,
    system=[
        {"type": "text", "text": plant_procedures, "cache_control": {"type": "ephemeral"}},
        {"type": "text", "text": "Report time: " + now},
    ],
    messages=[{"role": "user", "content": shift_notes}],
)
```